**Two 500s came back from the Compliance API today. One succeeded on the second try and the other never did. How can I know in advance which kind I have?**

Look at the `x-should-retry` response header. When a Compliance API 500 carries `x-should-retry: false`, the failure is deterministic, meaning the same request fails in exactly the same way on every attempt. Sending it again gains nothing.

A 500 that lacks `x-should-retry: false` is transient. Retry that one with exponential backoff: wait 1 second, double the wait after each failure, and cap it at 60 seconds. Your error that cleared was most likely this kind.

If you escalate the persistent one to support, include the value of the `request-id` response header.